**Markifact's AI Search Visibility MCP: Microsoft Clarity and Search Console**

Markifact's AI Search Visibility MCP works with two named services, according to Markifact's listing in the Claude marketplace. With Microsoft Clarity, it tracks AI citations and AI crawlers. From Search Console, it reports AI Overviews and AI Mode clicks. These two functions sit alongside its check of how AI services answer about a brand, and all of them are described under the plugin name AI Search Visibility by Markifact.